**Claude just called `wait`. What does my client do now?**

Your client handles the timing, because the Claude Messages API does not wait after a call to the wait tool (`wait_20261101`). Send the next request when a result from a running tool call is ready, or when a time limit has passed. That limit is any `timeout_seconds` in the `wait` call's input, or the `max_wait_seconds` you set on the tool:

```json
{"type": "wait_20261101", "name": "wait", "max_wait_seconds": 300}
```

In that next request, answer the `wait` call with a `tool_result` of its own. Each ready result goes in as its own `tool_result`, carrying the `tool_use_id` of the call that it belongs to, not the ID of the `wait` call. The API doesn't enforce `max_wait_seconds`, so ending the wait is your code's job.